A developer scripting the registration and activation of a Google Cloud Storage bucket through Claude Platform's Admin API has two credential checks to make first. Does the account that owns the credential hold the admin role? And is the credential an access token scoped to `org:admin`? Every request in the setup of customer-owned storage, the part of the Enterprise Frontier Safeguards beta that puts Sealed Safety Data in the customer's own bucket, needs a yes to both questions.